A certificate-inventory tool reads scan output and files each expiring certificate through a tool call. On Claude Mythos 5 it forced that call. Claude Mythos 5.2 returns a 400 error for the forced `tool_choice` types `any` and `tool`, so the developer needs another way to get well-formed records.

The usual answer is to set `tool_choice` to `auto`, state explicitly that the filing tool should be called, and mark the tool `strict: true`. JSON outputs are the alternative when the goal is simply structured data.

One check decides whether those options exist. In an organization with customer-managed encryption keys, neither strict tool use nor JSON outputs is available for Claude Mythos 5.2. There, the request keeps `auto` and the instruction, and the application's own code validates the tool input, for example by confirming that the hostname and expiry date are present before saving.